A pharmacy student writing a paper on Parkinson's disease treatments uses Claude on her own. She has been pasting registry pages into the conversation one after another so that Claude can compare the studies.

She can give Claude direct access to the registry with the ClinicalTrials.gov connector, a remote connector to the NIH/NLM database of over 500,000 registered trials. An individual Claude user connects it in three steps:

1. Navigate to Settings > Connectors.
2. Find "ClinicalTrials.gov".
3. Click "Connect".

After that, she can skip the pasting and ask a question such as: "What companies are developing drugs for Parkinson's disease? Analyze their trial endpoints". Endpoints are the outcome measures of a trial, and the connector includes tools for searching trials and comparing those measures.